`open_pull_request` is the custom tool through which the agent in the Sentry autofix quickstart (anthropics/claude-quickstarts) asks for a pull request. The Claude Managed Agents session emits an event, and the host server answers it:

```
agent.custom_tool_use {branch, title, body}
user.custom_tool_result {PR URL | error}
```

Between those two events the host calls the GitHub REST API. It uses its own token, picks the repository and base itself, and writes the "Fixes <short-id>" line (for example `Fixes SHOP-1A`). The agent gets back either the pull request URL or an error.